The eSafety Commissioner investigates complaints as one of its functions in Australia. It also helps to stop online risks, remove them and limit their impact. The Commissioner is the Australian Government's independent online safety regulator, and the Claude Help Center links to instructions for anyone who wishes to refer a matter to it.